**Questions and Answers for Finance Leaders: Anthropic's Claude Cowork Webinar**

**Which webinar covers Claude Cowork for finance teams?**
It is titled "How finance teams use Claude Cowork," and Anthropic makes it available on demand. Its featured speakers are Lisa To and Tim Ross, both of Anthropic.

**Whose use of the product does it show?**
The examples come from controllership teams and from FP&A teams, which do financial planning and analysis. Anthropic includes its own finance team. The work shown falls under forecasting, variance, close and consolidations.

**What role does Anthropic give Claude Cowork in the workflow?**
Anthropic positions Cowork as handling two things: first-pass narrative and supporting schedules. The first is the initial draft of explanatory text, and the second is the detail that backs up reported numbers.

**What is left for the people on the team?**
The judgment calls that need a human. Anthropic's stated aim in having Cowork take the early narrative and the schedules is that the finance team's time goes to those decisions.

**Does it help with objections from IT or the Controller?**
Anthropic lists practical answers to the rollout questions that a company's IT team and its Controller are expected to raise as one of the things viewers will learn.

**Which governance subjects does it name?**
Data handling, controls and audit trail are each named as topics. An audit trail is the record that lets someone trace how a piece of work was produced. These subjects are covered together with the wider rollout questions about Claude Cowork.